quote-build, the skill that produces make-to-order quotes in the Claude for Manufacturing plugin, can read prior quotes from Microsoft 365. When prior quotes for a customer are not available, the skill has no precedent for that customer. It tells Claude to state this plainly, and not to read the absence of earlier quotes as a sign that the customer relationship is new.